`workspaceVmDiskSizeGB` is a configuration key for Claude Desktop on third-party (3P) that sets the size of each user's disk for the working files of tasks. The size can be set in Claude Desktop 19.9903.0 and later, from 10 GB, the default, to 100 GB. On a Claude apps gateway, and before Claude Desktop 19.28495.0, use the key's earlier name, `coworkVmDiskSizeGB`. Add any increase to the recommended free disk space of 20 GB on macOS and Windows or 25 GB on Linux (beta).